Something odd shows up in the internal dashboard of a podcast editing service. When staff leave one of the customer ID boxes blank, the lookup of customers' storage buckets also returns storage that belongs to the service itself.

That result follows from how the Admin API filter works on Claude Platform. For Enterprise Frontier Safeguards (EFS), `GET /v1/organizations/external_storage` lists registered buckets, which the Admin API calls External Storage. The `user_profile_ids[]` query parameter filters the list by user profile ID, and an empty entry in it matches storage that the calling organization holds itself.

To see only customers' buckets, the dashboard should drop blank values before sending the request. It should keep an empty entry only when staff want the service's own storage. The filter accepts at most 10 IDs, so a longer list of podcast networks has to be split across several calls.